**I've heard the Apollo plugin's `/apollo:prospect` is supposed to tell you the credit cost before it enriches people, not just afterwards. True?**

That's correct. The skill carries an explicit credit warning at the lead enrichment step, the one that calls `apollo_people_bulk_match`. Its instruction to Claude reads: "Tell the user exactly how many credits will be consumed before proceeding." The warning asks for an exact count, given ahead of the call. You also see a figure afterwards, since the summary under the final lead table reports the credits consumed, but the advance notice is a separate requirement.